**Q: Is goose at Block limited to querying databases, or can it work with other tools?**

It reaches well past databases. Codename goose, the open source AI agent that Block runs internally with Claude in Databricks, uses MCP to connect diverse systems. Anthropic's case study on Block says the company can build an MCP server for any internal tool and plug that tool into workflows. One example is Block's operations team, which uses AI through this approach to close case tickets. The same multi-tool workflows help departments get to the data they need.